**Q: Choosing where to host our Claude workload. The design depends on uploading documents once and referring to them by ID. Does that rule out any cloud?**

It rules out two. The feature you describe is the Claude Files API, which stores an uploaded file and lets Messages API requests reference it through `file_id`. It is not available on Amazon Bedrock, and it is not available on Google Vertex AI.

A design built on `client.files.upload` and `file_id` references therefore can't run on either platform. If your team is committed to Bedrock or Vertex AI, plan the document handling without the Files API from the start.